A manufacturing firm signs its employees in with Microsoft Entra ID, and none of them have Google accounts. Elena, its systems administrator, wonders whether she must create Google accounts for everyone before they can use Claude Desktop on 3P with Google Cloud's Agent Platform (formerly Vertex AI).

She has two routes. The recommended one, for users who sign in with Microsoft Entra ID, Okta or another identity provider and lack Google accounts, is in-app Workforce Identity sign-in, configured with the `inferenceVertexWorkforce*` keys. Employees sign in with their corporate identity inside the app, and no Google identities are provisioned.

The alternative is to give employees Google identities that the identity provider backs, and then use in-app Google sign-in (the `inferenceVertexOAuth*` keys). Federating to an identity provider is an optional step of the Google Cloud setup.